**Q: We're a small brand and picky about wording. If we translated our Shopify store with Reversia, how much control would we get over terms and tone?**

Reversia's glossary, the set of merchant-defined rules it passes to Claude at translation time, offers three kinds of control, according to Anthropic's case study.

First, you can force a specific translation for a term, such as always rendering "vestiaire" as "wardrobe" in English. Second, you can exclude brand and product names from translation so they stay unchanged across every language. Third, you can add free-form instructions in natural language. The case study gives two examples: "Adapt shoe size conventions for the German market" and "Translate in a modern, accessible tone for urban 20–40 year-olds."